# Reference: where Claude Code usage, cost and audit data live

Claude Console (API) and Claude Enterprise both report on Claude Code, but the data differs in places.

| Data | Claude Console | Claude Enterprise |
|---|---|---|
| Lines of code written, acceptance rate, daily active users | Yes | Yes |
| Spend | Daily spend | Month-to-date spend per member, in Organization settings under Usage |
| Contribution metrics | Through the Claude Code Analytics API | PRs created and lines of code committed with Claude Code assistance |
| Audit logs | Not supported, though Claude Code supports OpenTelemetry | Audit logs and the Compliance API |

Four APIs have similar names and different jobs.

- The **Claude Code Analytics API** is the route to contribution metrics on Console.
- The **Claude Enterprise Analytics API** returns per-user engagement and Claude Code metrics, namely commits, pull requests and lines of code. It also has usage and cost endpoints.
- The **Admin API** handles programmatic management of the organization.
- The **Compliance API** includes audit log events. For Enterprise plans, transcripts of local CLI and Desktop sessions are available through it.

An engineering manager at an Enterprise organization who wants a script that pulls each developer's commits and pull requests should call the Claude Enterprise Analytics API, and the same API serves a finance script that needs cost data. A script that manages the organization belongs on the Admin API. A team still on Console that wants audit logs has no such feature there. Claude Code's OpenTelemetry support is available to that team, and audit logs come with Claude Enterprise.